**Q: I sent my MCP connector to the Claude directory and now I'm in the dark. Where do I see how the review is going, or whether a reviewer had comments?**

Both are part of managing your directory listing. After you submit, that is where you track the connector's review status and reviewer feedback. For context on what you might see, Anthropic scans a submitted server automatically for policy compliance and by default approves it as a Community connector, which you then publish. One thing arrives by email: if the listing is escalated to Verified review and your connector needs sign-in, a reviewer emails you to ask for test access.